`"ended"`, as a value of `ProcessingStatus`, describes a Claude message batch as a whole and does not mean that each request succeeded. In the Anthropic C# SDK, an ended batch can still include requests that errored, were canceled or expired. Each result is therefore inspected on its own through `item.Result`, which offers `TryPickSucceeded`, `TryPickErrored`, `TryPickCanceled` and `TryPickExpired`.

```csharp
await foreach (var item in client.Messages.Batches.ResultsStreaming(batch.ID))
{
    if (item.Result.TryPickSucceeded(out var ok))
    {
        // ok.Message is the response
    }
}
```